"CMEK keys can only be attached to workspaces in this organization that have inference data retention enabled." is the error Anthropic returns when a customer-managed encryption key (CMEK) is attached to a workspace that doesn't retain data. It indicates that the organization uses legacy zero data retention, also called Legacy ZDR. A key needs a workspace that retains data, so switch the workspace to **Standard data retention** and then attach the key.